Worried about running up a bill, the developer of a real-estate listings assistant lets her housekeeping script check and clear old brochures on Claude only once a month. She assumes every such call is charged.

With the Claude Files API, those calls cost nothing. Listing with `client.files.list()` and deleting with `client.files.delete()` are free operations in the TypeScript SDK, and so is uploading with `client.files.upload()`. Charges come when a file's content is used in a message: a brochure referenced by `file_id` in a Messages API request is billed as input tokens.

She can run the cleanup more often without paying for the list and delete calls, and base her budget on how much brochure content her messages include. The methods are called on `client.files` with no beta header and need `@anthropic-ai/sdk` 0.119.0 or later. The Files API is not available on Amazon Bedrock or Google Vertex AI.